**How to record a release, its deploy and its health in Sentry**

These steps use the Sentry REST API as described in the `sentry-api` skill of Anthropic's claude-tag-plugins repository. Requests go to `${SENTRY_URL}/api/0/` with `Authorization: Bearer ${SENTRY_TOKEN}`, and `{org}` is the organization slug.

1. **Create the release.** Send `POST /api/0/organizations/{org}/releases/` with a body of this shape, where `projects` holds project slugs:

```
{"version","projects":["slug"],"refs":[{"repository","commit","previousCommit"}],"dateReleased"}
```

2. **Attach commits through the release body.** The path `/api/0/organizations/{org}/releases/{version}/commits/` lists commits but has no POST. Commits go in the `commits` / `refs` arrays when the release is created or updated.

3. **Upload source maps or debug files.** POST them to `/api/0/organizations/{org}/releases/{version}/files/` as `multipart/form-data`. A GET on the same path lists them.

4. **Record the deploy.** POST to `/api/0/organizations/{org}/releases/{version}/deploys/` with `environment`, `name`, `url`, `dateStarted` and `dateFinished`. A GET there returns the release's deploys.

5. **Review what changed.** `GET /api/0/organizations/{org}/releases/{version}/commitfiles/` returns the changed files.

6. **Check release health.** The crash-free rate comes from the organization's sessions endpoint, which is not nested under the release. It takes `field`, `groupBy`, `interval` and `statsPeriod`; example fields are `sum(session)` and `crash_free_rate(session)`.

```
GET /api/0/organizations/{org}/sessions/?field=crash_free_rate(session)&statsPeriod=24h
```